Yuki, an integration developer, connects to a sales system that hands out access tokens only in exchange for a signed JSON Web Token (JWT). She has a small helper program that signs and swaps tokens, and she does not want to maintain it for Claude Tag sessions.

A Claude Tag Bundle credential of type `oauth2_jwt_bearer` does that job: Claude Tag gets an access token with a signed JWT (RFC 7523) and sends it. She creates it through the beta Claude API endpoint `POST /v1/organizations/claude_tag/bundles/{bundle_id}/credentials`. Four fields are required besides `type`:

```json
"auth": {
  "type": "oauth2_jwt_bearer",
  "audience": "https://login.crm.example",
  "issuer": "yuki-app",
  "private_key": "<RSA private key, PEM>",
  "token_endpoint": "https://login.crm.example/token"
}
```

`audience` is the `aud` claim and `issuer` is the `iss` claim. `private_key` must be an unencrypted RSA key in PEM format and is never returned. `token_endpoint` is the HTTPS URL that exchanges the JWT for the token.